A backend team lead runs long jobs in Claude Code cloud sessions on `claude-opus-5-5` and wants the full million tokens before the conversation compacts, rather than the default near 400K. There are three ways to raise the auto-compact window, the fill level at which Claude Code compacts. Inside a cloud session, she can run `/autocompact 1M`. For later sessions on one repository, she can commit this entry to its `.claude/settings.json`:

```json
{
  "modelSettings": {
    "claude-opus-5-5": { "autoCompactWindow": 1000000 }
  }
}
```

That entry covers one model version. To cover every model, she can add `CLAUDE_CODE_AUTO_COMPACT_WINDOW=1000000` to the cloud environment's variables. One exception matters to her team: a project's threads keep their own window.